An app store analytics startup tags millions of user reviews with Claude and wants each request to be cheaper. The developer's plan says only "shorten the prompt", and nobody has decided whether other settings may change.

For a cost or latency goal, prompt wording is usually not the largest lever. The biggest ones tend to be model choice and API parameters such as `effort`, `max_tokens` and caching. The `/claude-api hillclimb` workflow therefore has each of them declared explicitly in or out of scope before the tuning loop starts. The startup allows changes to `effort`, `max_tokens` and caching, and rules out a model change for now.

The goal itself is saved in `_state.json`, so a resumed session does not revert to climbing the score:

```json
"goal": {"target": "cost_usd", "direction": "lower", "hold": ["accuracy"]}
```